**When a Claude Tag credential update needs the secret again**

You have to supply the secret if a change to a Claude Tag Bundle credential alters a setting in `auth` (how it authenticates) or makes the credential match requests that it previously did not match. A rename does neither, so it works without the secret. Anything left out of the request stays as it was, including the host list `allowed_hosts` and the path list `path_prefixes`. For that reason a body like `{"display_name": "Internal billing API"}` is enough for a rename through Update Bundle Credential, a beta endpoint of the Claude API.